**The `unspecified` type on an EFS mark**

`unspecified` is a type that can appear on a mark in a user profile's `policy_attestations` field (`policyAttestations` in Java and PHP, `PolicyAttestations` in C# and Go). A mark records that a platform found its customer eligible for Enterprise Frontier Safeguards (EFS), and one made in the Claude Console might carry this type. The mark counts despite the label. Retrieve the profile with the `platform-efs-attestation-2026-11-05` beta to see it, since the field might be empty otherwise.